Evaluation tier limits on the Claude API sit below the standard limits documented for other usage tiers. New organizations, along with those that have little usage history, may begin on this tier while their account history is established. Anthropic uses the lower starting point as part of preventing fraud and abuse. The limits go up automatically as the organization accumulates usage history.